A team running a customer support desk stores each Claude response in its database and tidies the text on the way in, fixing whitespace and cutting long passages. One engineer notices that Claude's stored reasoning carries an extra value and asks whether the cleanup job can drop it.

That value is a signature. The Claude API relies on cryptographic signatures to check that a thinking block, the part of a response containing Claude's reasoning, is authentic. It matters when the support assistant calls a tool such as an order lookup: the request that posts the tool results should carry the complete thinking block that came with that tool request, unedited and with its signature. The team should exempt these blocks from the cleanup job, save them exactly as the API returned them, and send that saved copy back with the tool result.